When an Enterprise plan administrator creates a Claude Code configuration for one group in the admin console, nothing from the organization-wide configuration is merged into it. Any setting or plugin marketplace the group relies on must be written into the group's configuration, even if the organization-wide one already has it. This per-group capability belongs to server-managed settings, the mechanism that delivers Claude Code policy from the claude.ai admin console.